Match reports from an amateur football league arrive as free text, and a results site has Claude stream them back as JSON with teams and scores. The developer described that shape in a plain dictionary. Under the `anthropic` Python SDK 1.x, the streaming call now stops with a `TypeError`.

A raw dict or TypedDict is no longer a valid `output_format`. On `beta.messages.create()`, `beta.messages.count_tokens()` and batch params, the parameter has been removed altogether. On `messages.stream()`, `messages.count_tokens()` and `beta.messages.stream()`, which accepted a dict in 0.x, a dict now raises `TypeError`. The schema belongs under `format` in `output_config`:

```python
# 0.x
client.messages.stream(..., output_format={"type": "json_schema", "schema": match_schema})

# 1.x
client.messages.stream(..., output_config={"format": {"type": "json_schema", "schema": match_schema}})
```

Here `match_schema` is the site's own JSON schema dictionary. Calls that give the helpers a type, such as a Pydantic model, as `output_format` still work and need no edit.